The enterprise-search plugin from Anthropic contains a search skill with a note about queries that name someone: "When a query mentions a specific person, search for their messages/docs/mentions across all sources". Under this instruction Claude looks for three kinds of material, namely the person's messages, their docs and mentions of them, in every connected tool, which can include chat, email, cloud storage, a project tracker, a CRM and a knowledge base.